**Is there a separate "attach MCP server" method in the Python SDK? I can't find one.**

You attach servers as part of creating the agent. With Claude Managed Agents (beta), `client.beta.agents.create` takes Model Context Protocol (MCP) servers in `mcp_servers` and their toolsets in `tools`:

```python
agent = client.beta.agents.create(
    name="GitHub Assistant",
    model="claude-opus-5-6",
    mcp_servers=[
        {"type": "url", "name": "github", "url": "https://api.githubcopilot.com/mcp/"},
    ],
    tools=[
        {"type": "agent_toolset_20260401"},
        {"type": "mcp_toolset", "mcp_server_name": "github"},
    ],
)
```

Here `agent_toolset_20260401` is the built-in agent toolset, which can sit in the same `tools` list as the MCP toolset. The `mcp_server_name` has to match the server's `name`, and no token goes into this call.